A cloud operations engineer named Priyanka has taken over a Google Cloud project from a colleague who moved to another team. The project uses Claude on Google Cloud's Agent Platform, and before she changes anything she wants to see which encryption keys and storage buckets are set for it and how each region stands.

The Claude API has a beta endpoint for this in its organization Providers group, called "Get Google-Managed Project Data Controls":

```
GET /v1/organizations/providers/google/projects/{project_number}/data_controls
```

Priyanka puts her project's number in place of `{project_number}` and sends the request. The response gives the Google Cloud project's encryption keys and storage buckets for Claude on Google Cloud's Agent Platform, together with each region's status. One call covers the project named in the path, so she gets the keys, the buckets and the per-region status at once.